**Key features of C# LSP**

C# LSP, the C# language server plugin for Claude Code, has these key features according to its marketplace listing:

- automatic error detection and reporting
- go-to-definition
- find references
- code formatting with `.editorconfig` support
- smart suggestions based on project context

They are delivered through the Roslyn-based csharp-ls language server, which powers the plugin's code intelligence for C# projects.